**The form closed before you replied**

Closing the form too early, or denying the permission prompt that can precede it, doesn't end a server-run job in a claude.ai chat or Claude Code cloud session. The job goes on waiting, and Claude can bring the question back when you ask. The normal sequence is to choose **Allow** on the prompt, if there is one, and fill in the form. This applies to questions from an MCP task, a long job run by a Model Context Protocol server, outside Cowork and scheduled work, where you can't reply.